Sim Francisco, a synthetic model of San Francisco's population from the Claude Opus 4.8 Build Day hackathon, produced its forecasts on models with an October 2023 knowledge cutoff. It forecast the 2024 presidential vote at 81.3% Democratic against an actual 83.8%, and San Francisco's March 2024 Prop A at 70% against an actual 70.38%. It tracks prediction markets like Kalshi and Polymarket within a couple of points. Anthropic noted that Sim Francisco is an independent hackathon project that uses election forecasting as an example, and that this is not an Anthropic endorsement of AI-simulated election predictions as a use case.